Grouping by project and grouping by project tag are beta features of the Usage and Cost Analytics API. They break down usage and cost by claude.ai project, or by a label that an organization puts on a project, such as `cost_code`. Only Claude Enterprise organizations that have access to project tags can use either grouping. A Claude Console organization breaks down cost by workspace with the Usage and Cost Analytics API instead.